# Reply to a request to expose `mcp-proxy` in our Claude Enterprise MCP tunnel

Hi Dana,

You asked for two changes to the Docker Compose stack that runs our MCP tunnel: publishing the proxy's port for your test script, and mounting all of `./data` into `mcp-proxy` to shorten the file. I'm declining both.

On the port: `mcp-proxy` accepts callers without authenticating them. A process that can talk to it can talk to our MCP servers, so the Compose file stays free of `ports` entries. Attaching your script's container to the Docker network that Compose creates has the same problem, and it is also why we limit who can run processes on that host.

On the mount: the proxy must not be able to read the certificate authority (CA) key or the connect token. It gets its config file and these two files, and nothing more:

```yaml
- {type: bind, source: ./data/tls.crt, target: /data/tls.crt, read_only: true, bind: {create_host_path: false}}
- {type: bind, source: ./data/tls.key, target: /data/tls.key, read_only: true, bind: {create_host_path: false}}
```

`./data/connect-token` is bound as a file into `tunnel-client` alone, with the same `read_only: true` and `create_host_path: false` options.

You pointed out that the containers are already locked down. They are: the `x-hardening: &hardening` block gives `setup`, `mcp-proxy` and `tunnel-client` the user `65532:65532`, `read_only: true`, `cap_drop` of `ALL`, `no-new-privileges:true`, and logs capped by `max-size: "10m"` and `max-file: "3"`. None of those settings makes the proxy check who is calling. These files are a reference deployment that we must adapt to our own security requirements.

Sam